**Two cautions for `thread.params`**

`thread.params` (C#, Go: `thread.Params`; Java: `thread.params()`; PHP: `$thread->params()`) holds a message thread helper's fields and full conversation, ready to seed a new thread. Message threads are a Claude API beta under the header `message-threads-2026-08-12`. The first caution is about prompt caching: messages are sent exactly as you gave them, so their `cache_control` breakpoints come along and must total no more than 4. The second is about request options, which the params omit in all SDKs but Ruby. Supply them again.